A dental clinic's scheduling assistant on Claude Sonnet 5.5 passes appointment details to a `book_slot` tool, and the calendar backend breaks on arguments of the wrong shape. The developer found an older snippet that requires a tool call and locks its arguments to the schema, but it returns a 400 here.

The snippet pairs `tool_choice` `{"type": "any"}` with `strict: true`. That combination applies only on models that support forced tool use, such as Claude Opus 5 and Claude Fable 5. Claude Sonnet 5.5 rejects `any`.

The schema protection is still available. Set `"strict": true` on the `book_slot` tool definition and send `"tool_choice": {"type": "auto"}`. The arguments then stay schema-valid when `stop_reason` is `tool_use`, so the code should run the tool only on that stop reason. Because `auto` lets Claude skip the call, ask for it in the prompt and retry when it is missing.